A developer who wants to raise the quality score of an app built on the Claude API, or cut its cost or latency while quality holds, needs something to measure with before making any change. The required tool is a command-line program that sends a fixed set of prompts through the app and prints a score. Having this runnable eval script in hand is the entry condition for `/claude-api hillclimb`, the flow that repeats rounds of evaluation and code change until the score stops moving or the budget runs out.